**"Add custom connector" on Claude Pro and Max plans**

"Add custom connector" is the option that links an individual Pro or Max account to a remote MCP (Model Context Protocol) server, which gives Claude access to internet-hosted tools and data. It sits under "+ Add" on the connectors page. Enter the server URL exactly as the provider documents it, path included (for example, https://example.com/mcp), and click "Continue." Check the name that Claude filled in, since users see it in the connectors list. Check the sign-in method as well, then click "Add" to finish.